If several teams will share the same set of Claude's access in Slack, a label describing the capability keeps its meaning for all of them: `monitoring`, `gtm-tools`, `github-write`, or `data-readonly`. Where the thing being reused is everything a single team has, labeling by team fits, as in `devprod-team`. This choice is made in the **Name** field when creating a Claude Tag bundle, and admins later rely on that name to pick bundles for a channel.